**Q: Shape of the user object in `actor` and `resolved_by` when approving a spend limit increase through the Claude API?**

In the response from the beta Approve Spend Limit Increase Request endpoint, `actor` is who submitted the request and `resolved_by` is who approved or denied it. A user in either field looks like this:

```json
{
  "deleted": true,
  "email_address": "email_address",
  "name": "name",
  "type": "user_actor",
  "user_id": "user_01WxYzAbCdEfGhJkMnPqRsTu"
}
```

`name` and `email_address` are null when the underlying account is unavailable or has been deleted, and `deleted` is true only for deleted accounts. Check `type` before parsing `resolved_by`, because that field can also be a scoped Admin API key acting for the organization, or `null`.